Tomás is filling in the settings of a token-verification library for a gateway that Claude will call from Slack. The form asks where to find the public keys, and he is about to ask his administrator for a login to download them.

No login is needed. Claude Tag's Federated agent access signs its identity tokens with keys described in two public documents, and both can be fetched without authentication:

```text
OIDC discovery document:
https://identity.anthropic.com/agents/.well-known/openid-configuration

Signing keys (JWKS):
https://identity.anthropic.com/agents/jwks.json
```

The first is the OpenID Connect (OIDC) discovery document. The second is the JSON Web Key Set (JWKS), which the discovery document names as its `jwks_uri`. Tomás points his verifier at these addresses and avoids copying a single key into his configuration, because the signing keys rotate.